# Decision Guide: Reading Zoom Windows SDK Compiler Errors

The Zoom plugin for Claude, part of Anthropic's knowledge-work-plugins repository, includes a build-errors guide for the Zoom Windows Meeting SDK that maps compiler wording to likely causes.

**If the message says "identifier 'X' is undefined",** a header that defines `X` has not been included, or an SDK header came before `<cstdint>`.

**If it says "unknown override specifier",** a type in the method signature is undefined. A missing include or a wrong include order is the usual reason.

**If it says "cannot instantiate abstract class",** a pure virtual method, one marked `= 0` in the SDK header, has no implementation.

**If it says "incomplete type",** the compiler has seen only a forward declaration, and the header holding the full definition must be added.

**If it is C3668, "method with override specifier 'override' did not override any base class methods",** the signature does not match the base class exactly, or the interface has no such method, usually because of conditional compilation.

**For any build error,** the guide's checklist asks these questions:

1. Is `<windows.h>` the first include?
2. Does `<cstdint>` follow it in all headers?
3. Does `<cstdint>` come before every SDK header?
4. Is `meeting_audio_interface.h` ahead of `meeting_participants_ctrl_interface.h`?
5. Is `zoom_sdk_raw_data_def.h` included for raw data delegates?
6. Are all pure virtual methods implemented?
7. Is `WIN32` among the preprocessor definitions?
8. Do signatures match the interface exactly, `const` included?
9. Are methods under `#if defined(WIN32)` handled correctly?